`claude plugin init`, the Claude Code shell command that scaffolds a plugin, has flags for manifest details and for overwriting. `--description <text>` sets the manifest description. `--author <name>` sets the author name and defaults to `git config user.name`. `--author-email <email>` sets the author email and defaults to `git config user.email`. `-f` or `--force` overwrites an existing `.claude-plugin/` at the target.

```bash
claude plugin init my-helper --description "Formatting helpers" --author "Sam Lee"
```